# How to copy a Slack channel's subject for Federated agent access in Claude Tag

When Claude Tag calls a gateway, AWS, Google Cloud or an authorization server connected through Federated agent access, it presents a signed identity token. The token's `sub` claim, the subject, names one agent in one organization. A rule that trusts a specific channel needs that channel's full subject.

**Who can do this:** an organization Owner, or an admin with full Claude Tag management permission.

1. Open **Claude's access > Channels** and select the channel. A channel gets a page and an agent ID only after Claude joins it or you set it up first.
2. Switch to the **Advanced** tab.
3. Under **Identifiers**, copy **Subject for federated access**. This is the subject that the channel's new sessions use, and the text after `/agent/` is the agent ID.

**If the page says there is no subject yet.** Certain channels, such as a private channel shared across workspaces in your Enterprise Grid, receive a subject only at their first session. Mention `@Claude` in the channel and reload the page.

**If the page shows "Roles that trust this sub value are open to other channels too".** The agent behind this subject serves several channels, so a rule pinned to it admits tokens from those channels as well. Subjects taken from tokens or logs can be shared in the same way, and they come with no warning.

**If the console shows no subject.** Slack Connect channels, group DMs and direct messages from members without a Claude account are among the cases with no displayed subject, and an older thread may use a subject other than the one shown. Read the value from the tokens you receive or from your cloud provider's logs. Add it to a rule only after confirming that it begins with your **Subject prefix**, `wimse://identity.anthropic.com/org/<your organization ID>/agent/`.